Before any reply to an inbound prospect is drafted for Anthropic's business development team, Claude reads a document of the sales inbox's most common questions and the team's best answers to them. Keeping that document current is also part of the arrangement: Claude keeps verifying it and marks content that might be stale, leaving users to validate the flags. John Albert, writing on August 7, 2026, said Claude helped build it once he pointed to the relevant sources. The team treats it as its sales knowledge base.